**Q: I remember the plugin-dev guidance saying bug-fix releases for marketplace commands should go out once a month. Do I have that right?**

The monthly cadence belongs to a different release type. For marketplace Claude Code slash commands, the marketplace-considerations reference in the plugin-dev plugin's command-development skill suggests this schedule:

```markdown
Release schedule:
- Patches: As needed
- Minors: Monthly
- Majors: Annually or as needed
```

Patches, the bug-fix releases (x.y.Z), have no fixed interval and ship when they are needed. Minor versions (x.Y.0), which add backward-compatible features, are the monthly ones. Major versions (X.0.0), which contain breaking changes, come annually or as needed.